Someone blocked from attaching a new Claude Tag Bundle might still extend Claude's reach by editing what an existing Bundle holds. Bundles give Claude access to things such as repositories, and only some manual changes to them are refused: attaching and detaching are, while certain others, content edits among them, go through. Claude Enterprise organizations that run a pipeline on the beta Claude Tag API should plan for this gap in Claude Tag read-only mode.